Reading through a teammate's setup for a ski-resort lift-status assistant, an engineer notices that Claude calls an address beginning with `echo`, while no container carries that name. He wonders how the request finds its way to the sample server.

The link is the `routes` map in the proxy config of an MCP tunnel, a Claude Platform feature in research preview for connecting Claude to private MCP servers. In `config/mcp-proxy.yaml`, every entry pairs a subdomain name on the left with an upstream MCP server URL on the right:

```yaml
routes:
  echo: http://hello-mcp:9000
```

Here `echo` is the subdomain, and its traffic goes to the quickstart's `hello-mcp` container on port 9000. Claude therefore reaches the sample server at `https://echo.<your-tunnel-domain>/mcp`, although nothing listens on a public port. The subdomain and the container name differ because the route is what joins them.